**Create key is grayed out for me in the Claude Console. Bug?**

More likely it's a matter of permissions. When the **Create key** button on the Claude Console's API keys page is disabled or missing altogether, there are two possible causes to check. Your role might not allow you to create a Developer API key, the secret that lets code call the Claude API. Alternatively, an organization admin might have turned off key creation. To work out which applies and what to do about it, see "Who can create which key" on the Developer API keys page of the Claude Platform docs, which also covers the roles that can create keys.